**Questions and answers on policy-monitor's modes, DSAR reading and HIPAA checks**

These answers concern the policy-monitor skill in the privacy-legal plugin of Anthropic's claude-for-legal GitHub repository.

**What decides which mode runs?**
The input does. No argument, the `--sweep` flag or a scheduled trigger selects sweep mode, in which the outputs folder is scanned and everything since the last sweep is compared with current policy. A description of a proposed new practice selects direct query mode, which compares only that practice with the policy and suggests updates.

**What does a sweep take from DSAR responses?**
From responses to data subject access requests, it extracts data categories absent from previous responses and any systems newly added to the systems list. Categories that are collected but unstated in the privacy policy are flagged.

**What happens if outputs show health data and HIPAA is not in the footprint?**
The footprint is the list of regimes under `## Regulatory footprint`. If it reads "GDPR / CCPA" and the scan surfaces protected health information (PHI), the skill tells Claude to raise the footprint-versus-practice mismatch before going further. The same holds for nonpublic personal information (NPI) and student data. Claude is to ask whether GLBA, HIPAA, FERPA or COPPA should be added and whether a sectoral notice exists for comparison.

**Which document is checked once HIPAA is listed?**
For a covered entity or business associate, it is the Notice of Privacy Practices (NPP), 45 C.F.R. § 164.520. The sweep flags outputs implying new uses or disclosures, new routine categories or changed patient-rights mechanics.

**Is there a named HIPAA example?**
Yes. A business associate agreement signed with a new subcontractor flowing PHI, without a matching NPP refresh, is a gap.